`GET /v1/organizations/analytics/user_cost_report`, titled Get Per-User Cost in the Claude API, reports how much each user in an organization cost in USD over a chosen date range. The results are ranked by spend, which shows the users who account for the most cost. Only organizations on a Claude Enterprise plan can call it, and the request needs an API key that carries the `read:analytics` scope. It is a legacy report, and new integrations are directed to `GET /v1/organizations/analytics/cost`.

```http
GET /v1/organizations/analytics/user_cost_report?starting_at=2026-03-01T00:00:00Z
```